**Getting the output of a Message Batch**

After sending a batch of Message creation requests to the Claude API, a developer needs a way to read what the batch produced. The API delivers those results as a stream, and the file format is `.jsonl`. To request them for one Message Batch, the developer substitutes its identifier for `{message_batch_id}` in this call:

```
GET /v1/messages/batches/{message_batch_id}/results
```

The name of this endpoint is Retrieve Message Batch results.